**Q: We already track old price versus new price on revised quotes. My hunch is that the reason behind the change is worth more than the numbers. Does Claude for Manufacturing see it that way?**

A: Yes. In the change record that the Claude for Manufacturing `quote-build` skill keeps for each quote revision, the "why it changed" entry is called "the one that matters." The skill's argument is that six months later somebody needs to know why a price dropped. It may have dropped because the quantity went up, because a material price was re-checked and had fallen, or because somebody gave away four points of margin to win the job. The skill says these are three completely different facts and that only one of them is repeatable, which the old and new numbers alone do not reveal.